Some time ago, a historian pasted a long set of letters into an AI model and noticed that passages from the center of the collection seemed to get overlooked. She is starting a new project and wants to know whether that weakness persists.

The problem is known as "lost-in-the-middle": models historically struggled to attend equally to all parts of a long context, the context being the material a model is given to work from. According to Anthropic's guide "Best practices for prompt engineering for 2026," dated November 10, 2025, modern AI models, including Claude 4.x, have significantly improved context awareness capabilities that help address it.

The guide says these improvements help; it does not say the issue is gone. It still recommends structuring long material clearly, with the most critical details at the beginning or end, and considering whether focused subtasks would raise quality.